The config file for a language-flashcard app pins `claude-haiku-4-5-20251001`, because the team prefers an exact version to a short name. Upgrading to Claude Haiku 5.5, the developer hunts for the matching dated string and cannot find one.

None exists. On the Claude API, Claude Haiku 5.5 is called `claude-haiku-5-5`. That string is a fixed model ID: it carries no date suffix, and there is no separate alias to choose between. It replaces both forms used for Claude Haiku 4.5 on the Claude API, the dated `claude-haiku-4-5-20251001` and the shorter `claude-haiku-4-5`. The Messages API request becomes:

```json
{
  "model": "claude-haiku-5-5",
  "max_tokens": 16000,
  "messages": [{ "role": "user", "content": "..." }]
}
```

Amazon Bedrock writes the ID differently, so a deployment there needs the Bedrock form.